**Product wants our middleware to swallow the 400 that Claude sometimes returns when conversation history has changed, retry quietly, and hand back a clean response. Any reason to push back?**

Yes. That error comes from the Claude API's prefix check on models with preserved thinking, such as Claude Sonnet 5.6. It can appear when the system prompt, tools, or an earlier message changed and made later thinking invalid. Middleware that carries other people's requests shouldn't hide it.

Recovering on the caller's behalf is allowed, as long as you tell the caller that you did. A successful retry in your layer repairs nothing on their side: the history they hold still contains the change, and without a notice from you they might never learn it is there.